A plugin can fail to load in Claude Desktop on 3P although its marketplace is in `allowedPluginMarketplaces` and Claude Code managed settings list it under `enabledPlugins`. Once a plugin is named there, Claude Code disregards the copy Claude Desktop delivers and needs its own clone, which tracks a branch or tag instead of the commit pinned for Claude Desktop. The managed settings supply that clone's source through an `extraKnownMarketplaces` entry:

```json
"extraKnownMarketplaces": {
  "acme-internal": {
    "source": { "source": "git", "url": "https://git.acme.example.com/claude-plugins.git" }
  }
}
```